`ProtocolError` is what resource and prompt callbacks throw to report a failure in v2 of the MCP TypeScript SDK. Tool handlers can return a result marked `isError: true`, but resource and prompt callbacks have no `isError` channel. The mcp-builder skill's Node/TypeScript MCP Server Implementation Guide (SDK v2) describes protocol errors as JSON-RPC error responses that the client application handles and the model never sees.